**Backlog triage: four requests about our Claude login**

Our whiteboard app lets people sign in with Claude, a Beta Service in which users log in with their Claude account and we receive a signed ID token describing them. Endpoints, parameters and behavior can change during the beta. Four tickets came up this week.

**"Re-check nightly that a user's access is still valid."** Accepted. The ID token from the first sign-in is all we get today. An app that wants new ID tokens later, for a check like this one, asks for offline access, so the sign-in request has to change.

**"Add a way to disconnect Claude."** Accepted, and dependent on the first ticket. A sign-in that includes offline access makes a sign-in connection. We can end that connection, and so can the user, so our code must cope with an ending that we did not start.

**"Charge whiteboard summaries to the user's Claude account, since they are already logged in."** Closed as out of scope for this feature. Approving a sign-in does not let an app use Claude on the user's behalf or bill them. Having customers pay for the Claude usage in a product is the job of Linked billing, which is separate and needs its own proposal.

**"Have the CLI ask our API for the login result until it appears."** Rejected on security grounds. A CLI, desktop or mobile app that waits for the sign-in's result must not get it from our back end, whether by polling or otherwise. Someone else could sign in as our user.